# Review: a provisioning plan that reuses a saved API key in Claude Desktop on 3P

An administrator proposed this plan for rolling out Claude Desktop on third-party (3P), where a key saved in the in-app configuration window is stored in the `configLibrary/` files:

```text
1. Read the API key from configLibrary/ on the admin's laptop
2. Write that value into configLibrary/ on each new device
3. Put the same value in the managed profile and the bootstrap response
4. If a user sees the unreadable-key banner, have them type the key again at once
```

**Step 1.** Where the app has encrypted the key, a tool that reads it gets the encrypted value and not the key.

**Steps 2 and 3.** Don't write that value into another device's files, a managed profile, or a bootstrap response. A tool may write an unencrypted key into the `configLibrary/` files. That still works, and the app encrypts the key at the next launch where the operating system's secure storage is available.

**Step 4.** Retyping while secure storage isn't available gives only a temporary fix. The app saves the key unencrypted and uses it after a restart, then encrypts it at the next launch that has secure storage. A later launch without secure storage shows **Claude can’t read your saved key** again. The step also assumes that users have the key, so keep it somewhere they can get it again.

**Suggested change.** Deliver the real key through managed configuration. The app never stores such a key in `configLibrary/` or encrypts it, so it can't become unreadable this way. Windows profiles that don't keep the user's DPAPI keys between sign-ins need this route, or users enter the key at each sign-in. Sending users an exported **JSON config** file to import also serves users who don't have the key.